After reading one message in a tool conversation, a Go program may decide that the following request to Claude should differ from what was planned. The beta tool runner in Anthropic's Go SDK allows this without a switch to a hand-written loop. Code that steps the runner, one message at a time with `NextMessage()` or through the `All()` iterator, can alter the next request by way of a public field on the runner named `Params`.